A first Inference hooks round trip (Claude Enterprise only) proves that Anthropic can get a verdict from your AI security server. It has three steps:

1. Start a server that reads each request and answers `{"action": "allow"}`.
2. Publish it at a public `https://` URL, for instance behind a TLS-terminating reverse proxy on a host you control. Don't use a reverse-tunnel service.
3. Ask your administrator to set that URL as the endpoint and run **Test connection**, which reports the verdict your server returned.

Such a server also accepts unsigned requests, so signature verification has to be added before you enforce.